**Q: I'm writing a simulation in which several Claude Agent SDK agents interact in one shared environment. Can they share a container, and what tends to go wrong?**

They can. The multi-agent container pattern runs multiple SDK subprocesses inside one container, and it is best for agents that must collaborate closely, as yours do.

Two things need separating. First, give every agent its own working directory so that agents don't overwrite each other's files. Subprocesses inherit your application's directory by default, so pass a distinct `cwd` per agent, for example `options: { cwd: "/work/session-a" }` in TypeScript or `ClaudeAgentOptions(cwd="/work/session-a")` in Python.

Second, isolate settings loading, so that one agent's `CLAUDE.md` memory file doesn't leak across to the other agents.